For patent work done inside an AI assistant, such as searching prior art, running freedom-to-operate (FTO) research or building patent landscapes, the Claude plugin marketplace lists an offering from Patsnap. It supplies patent search, analytics and IP (intellectual property) intelligence, and its marketplace entry makes this claim: "Every finding traceable to its source." The offering is called the Patsnap IP Plugin.